The environment variable `ANTHROPIC_IDENTITY_TOKEN_FILE` is the handoff point between a GitHub Actions workflow and the Anthropic SDK under Workload Identity Federation (WIF). A workflow step saves GitHub's OIDC token, a JSON Web Token (JWT), at the path it holds. An SDK client built without credentials opens that file, exchanges the JWT for an Anthropic access token when it sends its first Claude API request, and reads the file again at each refresh.

```yaml
env:
  ANTHROPIC_IDENTITY_TOKEN_FILE: /tmp/gha-jwt
```